A teacher who wants to stay thoughtful as AI changes could try new tools in low-risk settings before anywhere else, talk over AI use with colleagues afterward, reread district guidance every semester, or follow researchers and educators they trust. These are the sample commitments given for Part II of the personal AI value document exercise in Claude Academy's AI Fluency for K-12 Educators course.